`_additionalProperties()` and `_id()` illustrate the two routes to raw JSON on an Anthropic Java SDK response. The first returns undocumented properties as a `Map<String, JsonValue>`, and `get(...)` looks one up by name. The second is an underscore-prefixed method, which gives a property's raw value as a `JsonField`, in this case `JsonField<String>`. Below, `client` is an `AnthropicClient` and `params` is a `MessageCreateParams`.

```java
Message message = client.messages().create(params);

Map<String, JsonValue> additionalProperties = message._additionalProperties();
JsonValue secretPropertyValue = additionalProperties.get("secretProperty");

JsonField<String> id = message._id();
```